**Our team wants to hand Claude a project that several people can follow and redirect. Claude Tag, Cowork, or Claude Code?**

Choose Claude Tag. It runs in Slack channels, everyone in the channel sees the work, and it is meant for shared work that the team should see and steer. It uses the team's access: service-account credentials that an admin sets per channel. It can add your personal connectors for your own tasks, with your approval.

The other two are individual tools by comparison. Cowork runs in claude.ai chat with your personal OAuth connectors, and Claude Code runs in your terminal or IDE with your local credentials and filesystem. In both, only you see the work.